The `strict` property turns on strict tool use in the Claude API, which makes tool names and inputs follow the tool definitions in the request.

```json
"strict": true
```

Four tool types go without it: the wait tool (`wait_20261101`), the MCP connector's `mcp_toolset`, `computer_toolset_20260801` and `browser_toolset_20260801`. For a user-defined tool there is one more limit, as `strict: true` rules out listing a code execution caller such as `"code_execution_20260120"` in `allowed_callers`.